**I'm building my own tool search so I can keep definitions in my database and send only names to Claude. Is returning a `tool_reference` enough?**

A name alone isn't enough. In the Claude API, a `tool_reference` block points to a tool, and the API expands it using the definition in your request. Each tool that your custom search references must have a matching definition in the top-level `tools` parameter.

Those definitions normally carry `defer_loading: true`, which keeps them out of Claude's context window until they are discovered. The flag affects what Claude loads, while the request still contains the full definitions. If your search returns `get_weather`, then `get_weather` has to be defined in `tools`. Referencing a tool with no definition there produces a 400 `invalid_request_error`.